**Lab exercise: one question, answered from TypeScript and from C#**

*Goal.* Ask `claude-opus-5-6` a question that needs two tools and print only its closing answer. You will use the tool runner, the beta SDK helper that runs tools on Claude's request and returns their results. Assume `getWeatherTool` and `calculateSumTool` are already defined and `client` is an Anthropic client.

*Part 1: TypeScript.* The tools belong in the `tools` parameter, as they do in Python, PHP and Ruby. Awaiting the runner skips the intermediate messages.

```typescript
const runner = client.beta.messages.toolRunner({
  model: "claude-opus-5-6",
  max_tokens: 1024,
  tools: [getWeatherTool, calculateSumTool],
  messages: [{ role: "user", content: "Is it sunny in Oslo? And add 8 and 34." }]
});

const finalMessage = await runner;
for (const block of finalMessage.content) {
  if (block.type === "text") {
    console.log(block.text);
  }
}
```

*Part 2: C#.* Here the tool list travels separately, as the second argument after `MessageCreateParams`.

```csharp
var runner = client.Beta.Messages.ToolRunner(
    new MessageCreateParams
    {
        Model = Model.ClaudeOpus5_6,
        MaxTokens = 1024,
        Messages =
        [
            new BetaUserMessageParam { Content = "Is it sunny in Oslo? And add 8 and 34." },
        ],
    },
    [getWeatherTool, calculateSumTool]
);

var finalMessage = await runner.RunUntilDoneAsync();
foreach (var block in finalMessage.Content)
{
    if (block.TryPickText(out var textBlock))
    {
        Console.WriteLine(textBlock.Text);
    }
}
```

*Check your understanding.*

1. Why do both programs loop after the runner finishes? The final message is a list of content blocks, so the code selects the text blocks. Python would test `block.type == "text"` and PHP `$block->type === 'text'`.
2. What replaces `await runner` elsewhere? Python calls `runner.until_done()`, Go `runner.RunToCompletion(ctx)`, and PHP `$runner->runUntilDone()`.
3. Where do tools go in Java and Go? Java chains `.addTool(...)` once per tool, and Go passes a `[]anthropic.BetaTool` first to `NewToolRunner`.